At the end of each session, a home-budget assistant writes a recap. The conversation history is full of earlier calls to account-lookup tools, and the recap must be text only. The developer currently appends "do not use tools" to the prompt and hopes it holds.

Two Claude Messages API changes from February 27, 2025 apply. First, the `tool_choice` parameter gained a `none` option that prevents Claude from calling any tools. Setting `tool_choice` to `none` for the recap request replaces the prompt instruction with an API setting.

Second, `tools` stopped being required when a request includes `tool_use` blocks (Claude's tool calls) and `tool_result` blocks (the results sent back). The recap request can therefore carry the full history of lookups without resending the tool definitions that produced it.